**My understanding is that the Engineering plugin in anthropics/knowledge-work-plugins only works with the exact tools listed in its `.mcp.json`. Correct?**

No. The `.mcp.json` file does pre-configure specific MCP servers, the connectors that link the plugin to outside tools, but those servers are not the only ones that work. The plugin's CONNECTORS.md describes plugins as "tool-agnostic": their workflows are written in terms of categories such as source control, CI/CD and monitoring, and they do not name particular products. Any MCP server that falls in the same category works. If your team monitors its systems with a different product than the pre-configured one, an MCP server for that product can fill the monitoring category, because the workflow asks for a monitoring tool and not for a brand.